A developer at a brewery-inventory software company drafts an email to Anthropic with her client roster attached, asking which companies qualify.

She can delete the draft, since end-customer names aren't sent to Anthropic for this check. A platform matches its end customers (its client companies) against the zero data retention (ZDR) eligibility list for Claude Platform on its own systems, using its own tools or the matching script from its account team.

The list is a CSV with a header row and two columns, `legal_name` and `domains`. Semicolons separate a company's domains, and some companies have none. For each brewery, she compares the legal name and the primary domain with those columns, ignoring personal email domains such as `gmail.com`. She then records the list version's ID, the date and the result for that end customer.